**Which Outlook clients does the Claude add-in support? Any licensing or mailbox prerequisites?**

Claude for Outlook runs in Outlook on the web, in both new and classic Outlook on Windows, and in Outlook on Mac. Two prerequisites apply. First, Outlook on Windows and Outlook on Mac each need a Microsoft 365 subscription. Second, the mailbox must be on Exchange Online, and that rule holds on every client, including Outlook on the web. Someone running classic Outlook on Windows, for example, needs both a Microsoft 365 subscription and an Exchange Online mailbox. On the Claude side, the add-in is available on all paid plans.